An instructor at a coding bootcamp is preparing a lab in which students connect Claude to a throwaway server on Kubernetes. She would rather not build and push a custom container image for it.

The `hello-mcp` sample for testing MCP tunnels on Claude Platform (research preview, access by request) runs on the `python:3.13-slim` image. Its Python source, `hello_server.py`, lives in a ConfigMap named `hello-mcp-src` and is mounted at `/app`. The container installs the `mcp` package when it starts:

```yaml
command: ["sh", "-c", "pip install --quiet mcp && python /app/hello_server.py"]
```

The file defines an `MCPServer` with a single tool, `hello`, which returns a greeting. It is served statelessly over streamable HTTP on port 9000:

```python
from mcp.server import MCPServer

mcp = MCPServer("hello-server")


@mcp.tool()
def hello(name: str = "world") -> str:
    """Say hello to someone."""
    return f"Hello, {name}!"


if __name__ == "__main__":
    mcp.run(transport="streamable-http", host="0.0.0.0", port=9000, stateless_http=True)
```